**Showing Claude.ai usage limits in the Claude Code status line**

*I keep hitting my Claude.ai limit by surprise in the middle of work. I already have a custom statusline script in Claude Code. Can it show how much I've used and when it resets?*

Yes, from version 2.1.80 onward. That Claude Code release, dated March 19, 2026, added a `rate_limits` field for statusline scripts, intended for displaying Claude.ai rate limit usage. It covers two windows, the 5-hour window and the 7-day window. The values are `used_percentage`, for how much of the limit has been consumed, and `resets_at`, for when the window resets. Have your script read those two values from `rate_limits` and print them. If the field is missing, confirm your installed version with `claude --version`.